# Design note: two redirect safeguards in Claude Code's MCP OAuth flow

Redirects matter in two places when Claude Code authenticates to a remote MCP server with OAuth, and a different error covers each.

## An OAuth endpoint redirects Claude Code's request

Claude Code stops an OAuth request for an MCP server because an OAuth endpoint redirected it, and reports one of two messages. The first names a destination and notes that the request can hold secrets. The second reports more than 5 redirects.

```text
Stopped an OAuth request, which can hold secrets: https://auth.example.com redirected it to https://other.example.com. Ask the owner of https://auth.example.com to remove that redirect.
Stopped an OAuth request: https://auth.example.com redirected it more than 5 times. Ask the owner of https://auth.example.com to fix those redirects.
```

The sender of the redirect is always the address listed first, here `https://auth.example.com`. Ask the party that runs it, for example the MCP server's operator, to remove or fix the redirect, then retry from `/mcp`.

## The authorization server redirects back to Claude Code

After the browser sign-in, the authorization server sends a redirect back to Claude Code, and Claude Code inspects its `iss` (issuer) parameter against the issuer in the server's OAuth metadata. The outcomes are:

* **`iss` names a different issuer.** The sign-in fails with an "Issuer mismatch in authorization response" error and the authorization code is not exchanged. A wrong issuer here is the signature of an authorization server mix-up attack.
* **`iss` is absent.** The sign-in passes the check.
* **`iss` is absent, but the metadata sets `authorization_response_iss_parameter_supported`.** Claude Code fails the sign-in.